Two path parameters define the target of `POST /v1/organizations/workspaces/{workspace_id}/rate_limits/{rate_limit_id}` in Claude's Rate Limits API, which is part of the Admin API. `workspace_id` selects the workspace, and `rate_limit_id` selects one rate limit group, such as a model group whose models share limits. The request sets or clears that workspace's own limits, called overrides, for that group only. It needs Admin API credentials. Claude Platform on AWS does not offer this operation.